**Q: A server in our `managed-mcp.json` isn't on the `allowedMcpServers` list, yet it started loading after a Claude Desktop update. Shouldn't the allowlist block it?**

Not anymore. For third-party (3P) deployments, Claude Desktop v1.46388.1 (2026-09-04) changed Claude Code's `allowedMcpServers` setting to govern only the Model Context Protocol (MCP) servers that users add themselves. As a result, a server from a `managed-mcp.json` file that the allowlist used to filter out began to load.

To keep that server off, use `deniedMcpServers`. The `allowedMcpServers` setting in question lives in Claude Code's own `managed-settings.json`, not in the managed-configuration schema.